In Anthropic's Claude for Manufacturing plugin, the `ncr-writeup` skill instructs Claude to run its recurrence search automatically when a nonconformance report (NCR) is written. The search looks for earlier cases of the same problem, and it does not wait for somebody to think of asking for it. The skill's reasoning is that detection is the only moment anyone is looking at this part and this defect, so a question left unanswered then is never answered.